A platform that wants a single customer's Enterprise Frontier Safeguards (EFS) Safety Cases can filter its poll, but the filtered results may be incomplete. Verification means requesting the unfiltered list and comparing the customer's user profile ID with `transcripts[].user_profile_id` (Java: `transcripts[].userProfileId`; PHP: `transcripts[].userProfileID`; C# and Go: `Transcripts[].UserProfileID`). The filter itself is the `user_profile_id` query parameter, spelled `userProfileId` for Java, `userProfileID` for PHP and `UserProfileID` for C# or Go.